**I assumed the AWS package works with whatever version of `@anthropic-ai/sdk` I already have installed. Is there really a minimum?**

Yes, a minimum was set in version 0.9.0. Released on 2026-10-20, that version of the AWS SDK package in Anthropic's TypeScript SDK repository (`packages/aws-sdk` in `anthropic-sdk-typescript`) began requiring `@anthropic-ai/sdk` 0.136.0 or later. An older `@anthropic-ai/sdk` does not meet the requirement of AWS package 0.9.0, so a project moving up from 0.8.0 (2026-10-14) should check which version it has installed and raise it to at least 0.136.0 if it is lower.